**A version check before every Claude for M365 deployment**

Each time an admin prepares to deploy the Claude Office add-ins through an LLM gateway, Amazon Bedrock, Vertex AI or Microsoft Foundry, a version check on the installer plugin comes first. The installed version appears in the output of `claude plugin list`. The latest published version is in the plugin's `plugin.json` in the `anthropics/financial-services` GitHub repository. If the local copy is behind, this shell command updates `claude-for-msft-365-install`:

```bash
claude plugin update claude-for-msft-365-install@claude-for-financial-services
```